**Giving Claude Tag access to GitHub repositories**

A team that wants Claude to open pull requests, review code, or follow up on CI from Slack needs to grant it GitHub repositories. Although Claude Tag can connect any app with an API through **Custom connector** and a matching **Credential type**, GitHub repositories are the exception: the admin doesn't pick one of those credential types for them. Repository access for Claude Tag is configured with the Claude GitHub App.